A developer at a community choir is building a Windows app for online rehearsals and wants all sixty singers arranged on screen by voice part. While filling in the seating plan, she also gives two sopranos the same slot by mistake.

Both points are covered in the Windows Meeting SDK advanced video guide of the Zoom plugin, in the anthropics/knowledge-work-plugins repository. The Windows-only `ISetVideoOrderHelper`, which batch-sets the video order in gallery view, can order a maximum of 49 users, so sixty singers won't all fit in the ordered list. When the same position is assigned to multiple users, only the last assignment applies.

```cpp
orderHelper->AddVideoToOrder(presenter1Id, 1);
orderHelper->AddVideoToOrder(presenter2Id, 1);  // same position: only this one applies
```

Positions are 0-based, with position 0 as the first gallery slot. She chooses at most 49 singers and gives each one a different position.